A technical writer at a crane rental company is drawing a sequence chart for new engineers and asks in what order things happen when a colleague attaches an inspection report on claude.ai.

The company uses file checks, in beta for Claude Enterprise. With **Check files** and **Enforce verdicts** on, outside shadow mode and inside the rollout percentage, a covered upload follows six steps:

1. The member attaches the file.
2. Anthropic checks the organization's size limit. A larger file is refused by default, and no request goes out.
3. Anthropic reads the file's sensitivity labels.
4. Anthropic sends a request, called a file frame, to the organization's AI security server while the upload waits.
5. The server returns a verdict within the **File verdict timeout (ms)**.
6. On `allow` the file proceeds. On `deny` the upload is refused.